Zoom Cobrowse runs on a two-role model, as described in the Cobrowse runbook of the Zoom plugin for Claude. The customer role, identified by `role_type=1`, starts the session. The agent role, identified by `role_type=2`, joins it. Confirming this model is the runbook's first preflight step, and it warns that a demo built with only one generic role should expect broken join behavior.